**The run ended but the agent said nothing**

Silence from a Claude Managed Agents (beta) agent after its workflow run (an execution of its multi-agent program) finishes has several explanations. An archived or terminated session gives the agent no follow-up turn. A reached budget delays the turn, as does a primary thread waiting on your client, though async tools let the agent read the outcome while a call is waiting on you. An interrupt may mean the turn never happens. In that case, prompt the agent with a `user.message`, or read `result` on `workflow_run.status_ended` directly.